Shorter requests and better results from Claude come partly from what has already been configured where you ask. In Claude Tag, when a tool is connected to a channel, or instructions or routines are added to it, everyone in the channel benefits without repeating the work. This shared, one-time channel setup is one of the things a public channel gives you that a DM cannot.